**Reviewer's rubric for a preserved-thinking audit report**

You have been asked to sign off on a colleague's audit of an application that calls the Claude API. It targets a model with preserved thinking (Claude Fable 5.2 or 5.1, Claude Mythos 5.2 or 5.1, Opus 5.5+, Sonnet 5.5+, Claude Haiku 5.5), where editing already-sent `system`, `tools` or message content invalidates the `thinking` blocks after the edit. Such an invalidation is a *break*. Check the report on four points.

1. **Are the assumptions stated?** Look for five: scope, traffic classes, platform and model, enforcement status, and the quality bar.

2. **Is the baseline complete?** It needs the share of conversations that broke, the spread of first-break turns, and the replayed-thinking coverage of the slice, meaning how much of the sample sent thinking back at all.

3. **Are causes ordered by reasoning lost?** Every entry should give the `pattern`, the place in the code, a note on whether the edit is intentional, and its cost in turns of reasoning.

4. **Does each cause have its own diff and tag?** *Applied and measured* requires before-and-after figures for break share and first-break turn, and an eval score if an eval exists. *Proposed* requires an expected effect. *Needs an eval* marks behavior-affecting fixes that have no eval yet, safety fixes aside. Send back a diff that bundles two causes.

A report may also conclude that no changes are recommended, and that counts as success. Accept it only when both conditions hold: thinking was replayed on most turns of the slice, and none of it was dropped.